Gwen runs workplace tools for an architecture firm and is sketching a table that shows how Claude Tag is configured in a Slack channel after each edit. She needs column names, and she needs to know which values are plain and which are nested.

The Claude API's beta Update Slack Channel endpoint, `POST /v1/organizations/claude_tag/slack_channels/{id}`, returns the channel with a `settings` object. The example response shows six entries:

```json
"settings": {
  "enabled": true,
  "environment_id": "environment_id",
  "guest_policy": { "type": "allow" },
  "instructions": "instructions",
  "model": "model",
  "reply_mode": { "type": "automatic" }
}
```

In this example, `enabled` is a boolean, while `environment_id`, `instructions` and `model` are strings. Two entries, `guest_policy` and `reply_mode`, are objects with a `type` field, here `allow` and `automatic`. Gwen's table has to read `guest_policy.type` and `reply_mode.type` for those two columns.